Deltas of type `input_json_delta` supply the `input` field of a `tool_use` block, the block in which Claude calls a tool, during a Messages API stream:

```json
{"type": "input_json_delta","partial_json": "{\"location\": \"San Fra"}
```

The `partial_json` value is a partial JSON string, a format chosen to support maximum granularity. The final `tool_use.input`, by contrast, is always an object. A client can accumulate the strings and parse them when `content_block_stop` is received. That event may not come for a block that stays open, and tool calls should run only when the stop reason is `tool_use`.